Claude went quiet in a moving company's crew-scheduling Slack channel minutes after a developer brought that channel under Terraform. Nothing in the file says to switch anything off.

The cause is a missing line. The channel had `enabled` stored as `true`, while the value that it inherits is `false`. With Claude Tag (a beta API for Claude Enterprise organizations only), a Terraform apply clears `enabled` when the configuration omits it. Once the stored `true` was cleared, the channel inherited `false` and Claude turned off.

Declaring the setting in the `anthropic_beta_claude_tag_slack_channel` resource brings Claude back:

```hcl
settings = {
  enabled = true
  # plus any of instructions, model, environment_id, guest_policy to keep
}
```

A workspace resource behaves the same way: omitting a stored `true` turns Claude off only if the inherited value is `false`.